**What name and email will appear in `git log` when an agent commits on a self-hosted Claude Managed Agents server? I only care about changing the email.**

Out of the box, the author is `Claude` with the address `noreply@anthropic.com`. Two settings control this:

- `git.commit_author_name` (`CMA_GIT__COMMIT_AUTHOR_NAME`) for the name
- `git.commit_author_email` (`CMA_GIT__COMMIT_AUTHOR_EMAIL`) for the address

They're meant to be set as a pair, so don't change the email alone. If you like the default name, set `git.commit_author_name` to `Claude` explicitly alongside your new address, then restart the servers so the edited settings file takes effect.